Model retirement is a regular part of how Anthropic manages Claude: as safer and more capable models launch, older ones are retired, which means they are no longer available and requests to them fail. The reason Anthropic currently deprecates and retires models is to ensure capacity for new model releases. For developers, the practical effect is that an application relying on a Claude model might need an occasional update to keep working.